Most of the upside of self-service analytics with Claude is within reach of a team starting from nothing, Anthropic's data team advises, if it builds three things. These are a handful of canonical datasets, a few dozen question-and-answer offline evals, and a thin knowledge skill. The team's own additional practices came only after that base existed. This advice appears in its June 2026 article "How Anthropic enables self-service data analytics with Claude."